**So I ran `claude mcp list` and got a red-flag-looking "Failed to connect" on one line. Is the command broken, or is my Claude Code install messed up?**

The command worked. `claude mcp list` puts a health status beside each MCP (Model Context Protocol) server it lists, and the failure you saw belongs to that one server: Claude Code tried to connect to it and couldn't. Statuses you may see include:

- `✔ Connected`
- `! Needs authentication`
- `✘ Failed to connect`

Read each as a report on the server named on that line. To look closer at the one that failed, run `claude mcp get <name>` for its details, or type `/mcp` within a Claude Code session to check server status.